**Is it really correct to hard-code `"agent.message"` in Go? A teammate's migration to Claude API version 2026-10-21 swapped our typed Managed Agents event constant for a bare string, and it looks like a regression to me.**

Your teammate is right. Go SDK v2 removes the enum types that had a single member and belonged to a required field with only one possible value. The constant for the beta agent message event came from one of those types, so it no longer exists. Code that reads a response now compares with the string:

```go
// Before
switch event.Type {
case string(anthropic.BetaManagedAgentsAgentMessageEventTypeAgentMessage):
}

// After
switch event.Type {
case "agent.message":
}
```

The JSON that the SDK sends and reads is unchanged. Optional fields, such as `BetaManagedAgentsBashToolConfigParams.Type`, keep their enums.